**Keeping the SDK in the lead when REST is also mentioned**

A developer may ask about embedding a meeting or building custom video with a Zoom SDK and mention the REST API in the same prompt. The intended outcome is that the SDK skill remains the primary skill and REST is used only for resource workflows. The router in the `zoom-general` skill of the Zoom plugin (anthropics/knowledge-work-plugins) flags this case by adding a message to the `warnings` field of its JSON handoff contract:

```json
"warnings": [
  "mixed SDK + REST intent; keep SDK as primary and use REST only for resource workflows"
]
```